**The `module` prop of `Shader`**

`module` tells a Claude Code mod's `Shader` element which shader file to run for an animated backdrop in the Desktop app's Code tab. Its value has to be a string literal, and the path resolves relative to the file that draws the element. In a mod whose `hooks/register.js` returns the element and whose shader sits at `hooks/glow.ts`, the value is `'./glow.ts'`. The `Shader` element requires Claude Code v2.1.326 or later in the Code tab.

```javascript
// hooks/register.js
return Shader({
  module: './glow.ts',
  values: { warm },
  children: [Svg({ source: STILL, alt: 'A dark blue background' })],
})
```

`STILL` is SVG markup and `warm` is a number sent to the shader.